**Q: Can Claude Tag ack or resolve PagerDuty incidents for us rather than just look at them? Any catch?**

Yes, provided you give the connector a read-write PagerDuty API key. With that kind of key, Claude Tag is able to acknowledge incidents and resolve them. The standard recommendation is a general-access read-only key, which covers reading incidents and on-call schedules.

The catch is scope. If you choose read-write, turn the PagerDuty connector on only in a private incident channel. Plan this before saving: the first credential you add for a service from the **Claude's connectors** tab goes live in every workspace and channel the moment it is saved, so check where the new connector applies first.